**`managedSourcesBehavior` in Claude Code**

`managedSourcesBehavior` is a Claude Code managed settings key. Set to `"merge"`, it makes Claude Code apply every admin source an organization delivers, such as server-managed settings, an MDM policy and a `managed-settings.json` file. Put it in the highest-ranked source you deploy, and also in the MDM profile of any machine that doesn't receive server-managed settings. It requires Claude Code v2.1.242 or later.

```json
{ "managedSourcesBehavior": "merge" }
```

Merging adds a lower source's list entries, such as `permissions.allow` rules and hooks, to the policy. Enable it only when developers can't create or edit an MDM policy or managed settings file on their machines.